The Windsor.ai for Web Analytics plugin in the Claude marketplace includes seven skills, each covering a data source or a kind of task:

- `google-analytics-4`
- `google-business-profile`
- `google-search-console`
- `product-analytics`
- `seo-tools`
- `web-analytics-get-started`
- `web-analytics-insights`

The first five deal with particular data sources reached through Windsor.ai. The last two handle setup and cross-source reporting, respectively.